Three wishes are on a freelance developer's list: tidy and test code once it changes, stop some files from being touched at all, and get a ping when Claude Code needs him. He is unsure whether one kind of automation covers them all.

They map to three hook events, where a hook is a command that Claude Code runs automatically in response to an event. The hooks-patterns reference of the claude-automation-recommender skill (claude-code-setup plugin) divides them this way:

- **PostToolUse** hooks handle auto-formatting, linting, type checking and running tests after edits, such as Prettier, ESLint, `tsc --noEmit` or Jest.
- **PreToolUse** hooks block edits to sensitive files, such as `.env`, and to lock files, such as `yarn.lock`.
- **Notification** hooks provide alerts, filtered by matchers such as `permission_prompt` and `idle_prompt`.

His configurations for all three go in `.claude/settings.json`.